**An exact figure without pressing anything**

Rafael owns a bakery and is scaling a recipe with awkward ratios. He types the calculation into Claude's official chat interface and wants a number he can trust. He selects no special option, and he notices that Claude runs some code before replying. Curious, he asks his developer cousin what happened.

She explains that he was watching tools at work. Tools are the model-controlled primitive of the Model Context Protocol (MCP): functions that Claude decides to call and whose results it uses directly. When someone asks Claude to perform calculations or execute code, Claude automatically decides to use available tools, such as JavaScript execution, to provide accurate results.

Rafael's part is simply to ask for the calculation. The choice to use an available tool belongs to Claude, unlike the conversation starter buttons, which illustrate user-controlled prompts.